Answering a data subject access request (DSAR) follows a fixed sequence: classify the request, verify identity, locate the data through a system walk, consider exemptions, and draft the response. The system walk relies on the systems list recorded in the plugin's configuration file, its CLAUDE.md. This guided process is what `/privacy-legal:dsar-response` runs in the `privacy-legal` plugin of Anthropic's Claude for Legal repository.